**Login settings for someone who prefers JSON**

Santiago keeps his server definitions as JSON snippets in a notes file and pastes them into Claude Code when he sets up a machine. A new analytics service came with an app ID, a secret and a registered port, and he is unsure where each belongs.

The command for him is `claude mcp add-json`, which adds an MCP (Model Context Protocol) server from a JSON config. The OAuth client ID and callback port go inside an `oauth` object, as `clientId` and `callbackPort`. The secret is handled by `--client-secret`, passed as a separate flag outside the JSON:

```bash
claude mcp add-json my-server \
  '{"type":"http","url":"https://mcp.example.com/mcp","oauth":{"clientId":"your-client-id","callbackPort":8080}}' \
  --client-secret
```

If Santiago registered a redirect URI of the form `http://localhost:PORT/callback`, `callbackPort` should be the port in that URI. He finishes by running `/mcp` in Claude Code and following the browser login flow.